**Read the whole message before picking a fix**

Complaints about `temperature`, a prefilled reply, or `budget_tokens` can be mistaken for the Claude API error about a thinking block whose earlier content changed. So can the words "cannot be modified", or an "Invalid `signature` in `thinking` block" message with nothing following it. None of them says the block is bound to a different conversation. On preserved-thinking models such as `claude-fable-5-1`, any of these lookalikes might remain even after you set the beta parameter `thinking.block_binding.prefix_mismatch_behavior`.